**`DANGEROUSLY_BIND_ALL_INTERFACES` in the MCP Inspector image**

`DANGEROUSLY_BIND_ALL_INTERFACES=true` is set in the MCP Inspector Docker image because a container has to bind the wildcard address to be reachable through `-p`. The setting applies to the container's interfaces and not to the host's. Host exposure depends on the port mapping, so every published port needs the `127.0.0.1:` prefix:

```bash
docker run --rm -p 127.0.0.1:6274:6274 ghcr.io/modelcontextprotocol/inspector
```

A bare `-p 6274:6274` publishes on every host interface. That puts the Inspector's backend, which spawns processes, and the page that discloses its token on the local network.